**Q: Half the rows on my Claude Code plugin dashboard say the plugin is called "third-party". Did someone really name a plugin that?**

No, that value is a redaction. On `claude_code.plugin_loaded`, the OpenTelemetry event Claude Code logs per enabled plugin at session start, `plugin.name` becomes `"third-party"` for any plugin outside the official marketplace and the built-in bundle. `marketplace.name`, sent when the marketplace is known, is replaced with `"third-party"` under the same condition. To see the real names, set:

```bash
export OTEL_LOG_TOOL_DETAILS=1
```

Redaction also affects versions. `plugin.version` comes from the plugin manifest and is sent only when two things hold: the name isn't redacted, and the manifest declares a version. A row named `"third-party"` will therefore have no version.